**I thought prefetching data for the agent makes everything faster. Any reason not to turn it on for a voice product?**

Yes. In the Claude latency optimization cookbook's test (November 2, 2026), prefetch shortened median (p50) task time by saving the agent's first lookup, but it delayed the first token in every model setting. The p90 time to first token moved like this:

| Setting | Without prefetch | With prefetch |
|---|---|---|
| Opus 5.5, low effort, fast mode | 0.65s | 0.92s |
| Sonnet 5.5, high effort | 0.71s | 1.69s |
| Haiku 5.5, high effort | 0.82s | 3.39s |

Prefetch therefore suits products measured on total task time, such as the cookbook's chat agent. Its phone line was ranked on time to first token, and the pick there left prefetch off.